Before shipping a subtitle-translation tool, a Rust developer starts sketching a wrapper that would resend Claude requests after network hiccups and server errors. Much of that work already exists in the library.

The beta Anthropic Rust SDK retries certain failures by default, up to two times, for three attempts in total. The covered cases are connection errors, timeouts, 408 Request Timeout, 409 Conflict, 429 Too Many Requests, and 5xx server errors.

One exception matters if the tool later submits whole seasons as a batch. Some create methods, including `client.messages().batches().create()`, are retried only after a 429 or when the SDK can't connect. The narrower rule is there to avoid creating duplicate resources, so a timeout or a 5xx error on that call isn't retried the way it would be for an ordinary request.